**No error appears when a deny rule misses the new address**

Nothing warns you if a rule elsewhere in your systems still names only the old issuer address after self-hosted Claude Managed Agents switches to an HTTPS issuer; the denial just no longer applies. Prevent it by adding the HTTPS URL ahead of the switch. Start with the rules and grants of your own authorization service. Continue with rules on headers populated by `from: creator_issuer`, on `principal.issuer` in short-lived token callback requests, and on the agent token claim `actor_iss`.